**Q: Haiku is so much cheaper than the other Claude models. Shouldn't I just run everything on it?**

No. Claude Haiku (`claude-haiku-5-5`) is inexpensive, at $0.10 per 1M input tokens and $0.50 per 1M output tokens, but it should be used only for simple, speed-critical tasks. Labeling text as positive or negative is a typical fit. This Python SDK call to the Claude API pairs it with `max_tokens=1024` and a low effort setting in `output_config`:

```python
simple_response = client.messages.create(
    model="claude-haiku-5-5",  # $0.10/$0.50 per 1M tokens
    max_tokens=1024,
    output_config={"effort": "low"},
    messages=[{"role": "user", "content": "Classify this as positive or negative"}]
)
```

For most tasks the default remains `claude-opus-5-6`, and high-volume production workloads belong on `claude-sonnet-5-6`.